**Q: Our company just moved to a Claude Team plan. Where do I control which plugins people can use?**

If you're an Owner of the organization, open **Organization settings > Plugins & skills** at https://claude.ai/admin-settings/skills. That is where Owners of Claude Team and Enterprise organizations decide which plugins members can use in claude.ai and in Cowork. A good starting point is the inventory view at https://claude.ai/admin-settings/skills?tab=inventory, where you can see what your organization already has, set each plugin's availability, or add plugins of your own. Depending on your organization's layout, that view may be a page called **Plugins** in **Organization settings** instead of a tab.